**Claude Platform timeline: November 12 to 16, 2026**

Four changes to deployment, auditing, key monitoring and model output arrived within five days.

**November 12.** Anthropic launched self-hosted Claude Managed Agents. The offering went further than self-hosted sandboxes: an organization ran the entire Managed Agents service on its own infrastructure and kept agents, sessions and session history there. Model requests went from the server to a provider of the organization's choosing, with Anthropic as the default. Organizations requested access through their Anthropic account team.

**November 13.** The Compliance API's Activity Feed narrowed its coverage of activities that belong to a member's account, a group that includes sign-outs, account deletions, and sign-ins by email link or social login. It had recorded them for every member. From this date it recorded them only if the member's email domain had been verified by the parent organization. Older entries remained in the feed, and the recording of SSO sign-ins didn't change.

**November 16, webhooks.** Organization webhooks, a beta feature, gained a pair of events about customer-managed encryption keys. `external_key.failed` signaled that the organization's key management service kept refusing a key, and `external_key.recovered` signaled that the key worked again.

**November 16, watermarking.** The release notes stated that text from four models carries Anthropic's text watermark on supported platforms: Claude Opus 4.6, Claude Opus 4.5, Claude Sonnet 4.5 and Claude Haiku 4.5. The Claude Help Center article "How Claude marks AI-generated content" lists those platforms. One exception applied. Output from these models might lack the watermark when a request gives `temperature`, `top_p` or `top_k` a non-default value.